**Q: Hardware Buddy firmware question. How do I acknowledge a desktop command, and how do I report failure?**

Every command that the Claude desktop app sends with a `cmd` field expects a matching ack in the Hardware Buddy BLE Protocol. The `ack` value repeats the command's name:

```json
{ "ack": "<same as cmd>", "ok": true, "n": 0 }
```

If your device couldn't carry out the command, set `ok:false`, and optionally add `error:"..."` with a message. The `n` field is a generic counter. For chunk acks, which are sent while a dropped folder streams to the device, it holds the bytes written; otherwise it is 0.